# Worked example: three days with a Claude Code Remote Control server

Priya has a Max plan and wants to steer Claude Code on her desktop from her phone. Remote Control does this while Claude keeps running locally. It is available on Pro, Max, Ultra, Team, and Enterprise plans and does not support API keys.

**Monday.** In her git repository she runs:

```bash
claude remote-control
```

The terminal asks `Spawn mode for this project:`, offering `1` for `same-dir` and `2` for `worktree`. She answers `1`, and Claude Code keeps that answer. She opens no inbound port for her phone, because the local session never listens on one and makes outbound HTTPS requests only. It registers with the Anthropic API and polls for work. Once her phone connects, the server routes messages between the mobile client and the local session over a streaming connection.

**Tuesday.** The same command now prints a `Spawn mode` line marked `saved for this folder`, which tells her that the server is reusing Monday's choice. She wants to try the other mode for a single run, so she stops the server and starts it with a flag:

```bash
claude remote-control --spawn worktree
```

**Wednesday.** Tuesday's flag applied only to its own run, so plain `claude remote-control` starts in `same-dir` again. Priya now prefers `worktree` and presses `w` in the server's terminal. That key toggles between `same-dir` and `worktree` while the server runs in either one. It works here because the folder is a git repository, and a `WorktreeCreate` hook would also satisfy the requirement. Claude Code saves `worktree` for the project.

Had she pressed `w` on Tuesday, the switched-to mode would have been saved too, despite the `--spawn worktree` flag.